# Which OAuth setting does this managed MCP server need?

This guide is for administrators adding a remote managed MCP server to Claude Desktop. It selects a value for the server's **OAuth** menu on the Enterprise Admin Console's **Connectors** page. "Identity provider" means the OAuth service that the server's vendor runs.

**Does the server skip sign-in, or authenticate with request headers?** Leave **None** selected. (The menu also lists **Anthropic-hosted client identity (requires Claude.ai sign-in)**, which this guide leaves aside.)

**Does the provider's documentation have you create an OAuth app, client or integration and copy its client ID?** If not, begin with **Auto-register (dynamic client registration)**. Where the provider supports it, you register nothing and fill in nothing; Claude Desktop registers itself per device at the user's first sign-in. If so, pick **Bring your own client** and continue.

**Is a secret needed?** Only when the client comes with one and the provider has no public or PKCE-only client type.

| Case | Register | Fill in |
| - | - | - |
| No secret | A public client (native or desktop application type), redirect URI `http://127.0.0.1:53280/callback` | **Client ID** |
| Token requests without the secret are rejected | A client with the same redirect URI, plus its secret | **Client ID**, **Authorization server**, and **Client secret** or **Client secret helper script** |

**Do extra fields apply?**

- A single-tenant Microsoft Entra app needs **Tenant ID**, which in turn requires **Scope**.
- A GCC High or DoD tenant is the exception: **Tenant ID** stays empty and `["https://login.microsoftonline.us/<tenant-id>/v2.0"]` goes in **Authorization server**.
- A provider without a discovery document needs both **Authorization URL** and **Token URL**.